After a year-end campaign, the sole fundraiser at a river conservation group usually pastes names into one form letter late into the evening. She would rather start from a separate draft for every person who gave, provided she stays within her organization's rules on AI.

Claude can take on the drafting, as the Claude Academy tutorial "Claude for nonprofits in action: AI policy" demonstrates. A development associate with thank-you letters to write shares her donor list, and Claude drafts a letter for each donor on it. The list is handed over only after a check: she first asks, "Can I put our donor list into Claude?", and Claude looks at the organization's own AI use policy and tells her what it says. The fundraiser can do likewise by asking about the policy, sharing the list afterward, and requesting one thank-you draft per donor.